**I'm in operations and new to all this. We want to adopt intent.md, but am I supposed to create the place where the files are stored? Does each contributor do that?**

No, that job belongs to the platform or engineering team, and it is done once. In Anthropic's AI-native SDLC playbook, the "intent home" is the shared, version-controlled location for intent.md files, the Markdown proto-specs that people write with Claude. A technical team member stands it up and also decides who can write to it. The write-access decision matters because many of the contributors will come from across the organization. If you plan to submit ideas, ask that team member to include you among the people who can write to it.